A wedding photographer uses Claude to manage shoots in her GoHighLevel calendar. Today her question has nothing to do with dates: she needs to look at an invoice and update a contact, and none of her calendar skills match.

The Appointment Booking for GoHighLevel plugin from MakeBox includes `more-gohighlevel-tools` for this case. The skill reads or changes any part of GoHighLevel other than appointments, and it shows everything MakeBox can do there. According to the plugin's listing, that amounts to more than 700 actions, with contacts and invoices among the areas covered.

The skill's description sets when it applies: use it "when no other installed skill fits, always before the first tool call". Her invoice and contact requests fit none of the appointment skills, so this skill is the one that applies.